**I'm tidying up our Claude Enterprise MCP tunnel and want an old certificate authority gone. Can I just message our Owner and ask for the oldest one to be revoked?**

Do one thing first: print the certificate authority (CA) fingerprint for each install of the tunnel stack, not just one. Match each 64-character hexadecimal value against the CAs under **Certificates** on the tunnel's page to see which ones your installs use. Only then ask an Owner, meaning someone with the Owner or Primary Owner role, to revoke a CA. The check matters because requests fail immediately on any install still using a revoked CA. If your release is earlier than 3.0.0, get the fingerprint from your Anthropic account team and revoke no certificate until then.